# Decision guide: what an Owner revokes during an MCP tunnel leak check

After a leaked MCP tunnel token is revoked in Claude Enterprise, the engineer hands the Owner a list of expected certificate authority (CA) fingerprints. The Owner compares it with **Certificates** on the tunnel's page and checks every token. Revoking a CA has a cost: requests fail at once on any install still using it, until an Owner adds it again or the CA is replaced. A CA whose key could be exposed must never be added again.

**Could an unrecorded CA account for one certificate?** An old or new CA qualifies only when all three conditions hold:

- A leftover-CA case applies. Either a replacement failed or is unfinished, or a CA was lost, with the old certificate possibly still served; or an install that has ever connected prints nothing or a fingerprint not found under **Certificates**; or you returned to the old CA with the new one possibly still served.
- A running proxy might still serve that CA.
- No record of its fingerprint exists.

If so, revoke no certificate on the tunnel, contact your Anthropic account team, and check the tokens anyway.

Then follow the first of these cases that applies, if any.

**Is a certificate or token unknown?** Unknown means that no cluster or host uses it and no Owner recognizes it. Revoke it unless the exception above rules that out. Whether or not you revoke, go to the response for a compromised MCP tunnel.

**Was your own CA revoked?** Calls fail until the CA is replaced. If the leaked credential was a connect token, have new connect tokens deployed first. Then ask the engineer to follow the procedure for a revoked CA.